A ceramicist who sells mugs and bowls through her Instagram account finds that private messages and comments pile up while she is at the wheel. She would like to work through them from Claude, and she wants the final say on every answer that goes out under her name.

The Instagram plugin listed in the Claude marketplace covers this case. It lets a user answer Instagram DMs (direct messages) and comments from Claude. She adds the plugin from its listing with Add to Claude and signs in with Instagram. Once signed in, she can see her conversations and comments, and the replies sent are the ones she approves. The sign-in comes first because it is what gives her that view of her conversations and comments inside Claude.